# How to Turn On Threshold Compaction with Google-Managed Claude Models on Google Cloud

Use these steps when a chat or tool-heavy task on Claude Models on Google Cloud (Google managed) may outgrow the context window. Threshold compaction has the API write a summary of older context automatically when input tokens reach a set trigger.

**Step 1: Build on the Messages API.** It is the sole API listed for threshold compaction on the Google-managed platform, and the status is beta. The same holds for Microsoft Foundry, whether hosted on Anthropic or on Azure. The Anthropic-managed Google Cloud offering is a separate platform that also lists Managed Agents, so check which one the project uses.

**Step 2: Pick one of the 17 supported models.**

| Family | Models |
| --- | --- |
| Fable | Claude Fable 5.2, Claude Fable 5.1, Claude Fable 5 |
| Mythos | Claude Mythos 5.2, Claude Mythos 5.1, Claude Mythos 5 |
| Opus | Claude Opus 5.6, Claude Opus 5.5, Claude Opus 5, Claude Opus 4.8, Claude Opus 4.7, Claude Opus 4.6 |
| Sonnet | Claude Sonnet 5.6, Claude Sonnet 5.5, Claude Sonnet 5, Claude Sonnet 4.6 |
| Haiku | Claude Haiku 5.5 |

The model named in the request also writes the summary, and a different model cannot be assigned to that job.

**Step 3: Send the beta header.** Include `compact-2026-01-12`, which Messages API requests need for this feature. A beta header opens up experimental features and new model capabilities ahead of their arrival in the standard API.

**Step 4: Opt in.** Add a `compact_20260112` edit to `context_management.edits`.

**Step 5: Decide on the trigger.** Keep the default of 150,000 input tokens, or choose another value of at least 50,000.